**How to cut the cost of a Claude model eval with the Batch API**

An eval runs several Claude models over the same cases to find out which one suits a task, and every call in it is billed. The Batch API can lower that bill.

1. **Send the eval through the Batch API.** It processes requests asynchronously and runs the same models for half the price on both input and output tokens. An eval suits it because nobody is waiting on the answers.

2. **Look up the rates.** Per million input and output tokens, the rates listed in August 2026 were $1 and $5 for Claude Haiku 4.5, $2 and $10 for Claude Sonnet 5, and $5 and $25 for Claude Opus 5. Those numbers are dated, and Claude's pricing page carries the current ones.

3. **Choose one pricing basis for the whole comparison.** Calculate every model at batch rates, or every model at standard rates. Mixing the two distorts the ranking. Halving Claude Sonnet 5's August 2026 rates gives $1 and $5, the same numbers listed for Claude Haiku 4.5, so a mixed table would show equal rates for models whose rates differ by a factor of two.

4. **Compare on cost per completed task.** Divide the total cost of a model's calls by the number of tasks it got right, considering only models that reach the accuracy you require.

5. **Measure speed separately when it matters.** Scoring accuracy and cost says nothing about latency. If your users will wait for the answers, time each model's responses on your own cases.